Seven headings organize the finished product metrics review: Summary, Metric Scorecard, Trend Analysis, Bright Spots, Areas of Concern, Recommended Actions, and finally Context and Caveats. The first is kept to 2-3 sentences, which state how healthy the product is overall, which changes stand out most, and the key callout. This layout is the output format of metrics-review, a skill within the Product Management plugin in Anthropic's anthropics/knowledge-work-plugins repository.